# Annotated script: granting Claude write access to one more repository in a Claude Tag Bundle

The Python script below gives Claude write access to `acme/web` through a Claude Tag Bundle, which grants Claude access to GitHub repositories wherever the Bundle is attached in Slack. It uses the Claude Tag API, a beta for Claude Enterprise organizations only, with the beta header `experimental-claude-tag-2026-10-21`.

```python
import anthropic

client = anthropic.Anthropic()  # (1)
bundle_id = "capp_011CZkZjLP1cWxj5EtMmdgbq"  # (2)

current = client.beta.organization.claude_tag.bundles.repositories.retrieve(
    bundle_id
)  # (3)

result = client.beta.organization.claude_tag.bundles.repositories.update(
    bundle_id,
    repositories=[*current.repositories, "acme/web"],  # (4)
)  # (5)

for repository in result.repositories:
    print(repository)
```

1. `ANTHROPIC_API_KEY` has to hold an Enterprise Admin API key. Because the script reads and then changes the lists, the key needs both `read:claude_tag` and `write:claude_tag`. The general Claude Tag API prerequisites apply as well.
2. Bundle IDs start with `capp_`.
3. One call brings back two lists: `current.repositories` has the entries with write access, and `current.read_only_repositories` has the ones Claude can only read.
4. An update replaces a list in full, so the new entry travels with all the existing ones. If the list held `acme-labs/*` and `acme/api`, this sends `["acme-labs/*", "acme/api", "acme/web"]`. Sending `["acme/web"]` alone would remove the other two. The added repository must be in a connected GitHub organization where Claude's GitHub App reaches it.
5. `read_only_repositories` is absent from the call, so the Bundle keeps that list as it was.

One gap remains between steps 3 and 4. If a colleague adds a repository to the write access list in claude.ai after the retrieve, the list that this script sends omits it, and the update removes it.